# How to track Zoom Meeting SDK usage with webhooks and reports

The "Minutes Calculation for Billing" guide in the partner-built Zoom plugin (GitHub repository anthropics/knowledge-work-plugins) records Meeting SDK usage as meetings happen and totals it later. According to the guide, the Meeting SDK bills in host minutes, which depend on meeting duration and not on participant count.

**Step 1: receive events.** Add an Express `POST /meeting-webhook` route that parses the body with `express.json()`, switches on `event`, and answers with HTTP 200.

```javascript
app.post('/meeting-webhook', express.json(), (req, res) => {
  const { event, payload } = req.body;
  
  switch (event) {
    case 'meeting.started':
      handleMeetingStarted(payload);
      break;
    case 'meeting.ended':
      handleMeetingEnded(payload);
      break;
    case 'meeting.participant_joined':
      handleMeetingParticipantJoined(payload);
      break;
    case 'meeting.participant_left':
      handleMeetingParticipantLeft(payload);
      break;
  }
  
  res.status(200).send();
});
```

**Step 2: save a billing record.** When a meeting ends, write eight fields from `payload.object` to the database. Note that `duration` is stored under the name `durationMinutes`.

```javascript
async function handleMeetingEnded(payload) {
  const { object } = payload;
  
  await db.meetings.insert({
    meetingId: object.id,
    uuid: object.uuid,
    topic: object.topic,
    hostId: object.host_id,
    startTime: object.start_time,
    endTime: object.end_time,
    durationMinutes: object.duration,
    participantCount: object.participant_count
  });
}
```

**Step 3: total the year so far.** The guide's `getMeetingSDKYTDUsage()` gets year-to-date (YTD) figures from Zoom's Reports API. It calls `getDailyUsageSummary(year, month)`, a helper that sums the daily report at `https://api.zoom.us/v2/report/daily`, once per month and waits for all of the calls together:

```javascript
const monthPromises = [];
for (let month = 1; month <= currentMonth; month++) {
  monthPromises.push(getDailyUsageSummary(year, month));
}

const monthlyResults = await Promise.all(monthPromises);
```

The function then adds up meetings, minutes and participants. Its result holds those totals, a month-by-month breakdown, and monthly averages for all three measures.